**The loop pattern and model round trips**

The batch-processing-with-loops pattern belongs to programmatic tool calling, the Claude API feature that lets Claude call your tools from code in a code execution container (version `code_execution_20260120` or later). It suits tasks where one tool runs once for each of N items, such as a revenue query for every sales region. Claude writes a single script that iterates over the items, which brings the number of model round trips down from N to 1. Claude Haiku 4.5 does not support programmatic tool calling.